A Python developer setting up a local environment wants to know which libraries an issue-driven coding agent depends on and what each one is for.

The `requirements.txt` of anthropics/riv2025-long-horizon-coding-agent-demo, the archived AWS re:Invent 2025 demo, includes these lines:

```
claude-agent-sdk>=0.1.6      # Core: runs Claude agent sessions
boto3>=1.28.0                # AWS SDK (CloudWatch, SSM, Secrets Manager)
PyGithub>=2.8.1              # GitHub issue/PR management
opentelemetry-api>=1.20.0    # OTEL trace propagation
aws-opentelemetry-distro     # AWS ADOT for CloudWatch delivery
```

The core dependency is `claude-agent-sdk`, which runs the Claude agent sessions. AWS calls to CloudWatch, SSM and Secrets Manager go through `boto3`, while `PyGithub` manages issues and pull requests. The two OpenTelemetry packages split tracing work: one propagates traces and the other, which has no minimum version listed, delivers to CloudWatch. The file also lists `python-dotenv>=1.0.0` and `diagrams>=0.23.0`.